A Windows developer building a desktop app for a law school wants to show what lecturers say as text during Zoom sessions. Before writing any caption logic, she needs the object that controls captions. The Zoom plugin's Windows Meeting SDK captions example, in `partner-built/zoom-plugin` of the `anthropics/knowledge-work-plugins` repository, gets it from the meeting service. Calling `GetMeetingClosedCaptionController()` on an `IMeetingService*` returns an `IClosedCaptionController*`, the interface behind both manual closed captions and live transcription. The example then tests the pointer for null. If there is no controller, it prints an error and returns, so initialization goes no further.

```cpp
IClosedCaptionController* g_captionController = nullptr;

void initializeCaptions(IMeetingService* meetingService) {
    g_captionController = meetingService->GetMeetingClosedCaptionController();
    if (!g_captionController) {
        std::cerr << "Failed to get caption controller" << std::endl;
        return;
    }
}
```